**Q: What can go wrong later with a read-only database view into our ERP?**

The Claude for Manufacturing plugin's access ladder names two repercussions of Tier 4, the read-only database view or replica. One is technical: vendor upgrades change schemas silently, so nothing errors and the query just returns the wrong thing or nothing. The other is commercial: some ERP vendors treat direct schema access as support-voiding. On that point the ladder says to ask the customer to confirm their position rather than assuming it, because the commercial risk belongs to the customer.